A museum's software developer holds a NetworkX graph `G` of artists, patrons and galleries. She wants to send Claude only what surrounds one painter, as readable text.

The Claude Cookbook knowledge graph guide has a Python helper for this, `serialize_subgraph(center, hops=2)`. It starts from a center node and, for each hop, adds the successors and predecessors of every frontier node, so edges are followed in both directions. It then takes the subgraph of the collected nodes and writes each edge on one line, deduplicated, sorted and joined by newlines.

```python
def serialize_subgraph(center: str, hops: int = 2) -> str:
    nodes = {center}
    frontier = {center}
    for _ in range(hops):
        nxt = set()
        for n in frontier:
            nxt |= set(G.successors(n)) | set(G.predecessors(n))
        frontier = nxt - nodes
        nodes |= frontier
    sub = G.subgraph(nodes)
    lines = [f"({s}) --[{d['predicate']}]--> ({t})" for s, t, d in sub.edges(data=True)]
    return "\n".join(sorted(set(lines)))
```

The function reads the module-level `G`, whose edges each carry a `predicate` attribute.